**Q: Does Claude have anything for Salesforce, and where would I get it?**

Yes. A Salesforce connector is listed in the Claude marketplace on claude.com, at https://claude.com/marketplace/plugins/salesforce-connector. The listing is titled "Salesforce" and carries the tagline "Sell, serve, and operate at scale with Salesforce." You add the connector from that listing through its "Add to Claude" link, which opens in a new tab. Below the tagline, the listing refers to the connector as the Salesforce MCP Server and describes it as a way for teams to reach Salesforce data and capabilities from inside the chat.